A language-learning app's infrastructure lead wants the signing key kept off the host that connects Claude Enterprise to the lesson-content server. She assumes the deployment will refresh its certificate, and she plans to use the authority that already serves every internal site.

The MCP tunnel option "Your own server certificate" keeps the certificate authority (CA) key out of the deployment, but both assumptions need correcting. Under this option the deployment runs no setup component and no renewal job, so she must renew the proxy's server certificate herself before it expires.

The CA must also be dedicated to the tunnel. Anyone who holds a connect token, the credential stored for the tunnel client, can impersonate the proxy if they can get a certificate for the tunnel domain from that CA. She creates a separate CA for the tunnel and puts the renewal date on the team calendar.